The `rlg_` prefix marks the `id` in the `group` object of a Rate Limits API entry, in the Claude Admin API. This opaque identifier never changes, and a given rate limit group carries the same value in every organization and on every workspace override. Those properties make `group.id` the field for matching entries across organizations or against a catalog that you maintain.

```json
{ "group": { "type": "batch", "id": "rlg_01Wn3pBz6kCg9vHtQ7mLxD5a" } }
```